# What a request with `"drop_block"` does

With `thinking.block_binding.prefix_mismatch_behavior` set to `"drop_block"` and the beta header `anthropic-beta: thinking-binding-controls-2026-08-01`, the Claude API drops thinking blocks made invalid by a change to earlier content. The request succeeds, and the `input_transformations` array lists each dropped block. Blocks that Claude produces after the change are kept. If thinking 1 and 2 are invalid, request 2 drops both and adds thinking 3, and request 3 drops the same two while keeping thinking 3. On preserved-thinking models such as `claude-mythos-5-1`, dropping can cost more and can affect output quality and latency.